**Q: Teleporting a Claude Code cloud session gives `Access denied`. Fix?**

Check two things when `claude --teleport` reports `Access denied` or `Remote Control session expired`.

1. Refresh your credentials. Run `/login` in Claude Code on your local machine, then try connecting again.
2. Verify the account. The account you're signed in to locally must be the one that owns the cloud session.

Both steps follow from how the connection works: `--teleport` uses a connection token that lives only a short time and is scoped to your account. The errors mention Remote Control because `--teleport` runs over the Remote Control session infrastructure that cloud sessions also rely on.